**I want only the sessions from version 1 of my agent. I assumed passing the version number by itself would be enough. Is that right?**

No. On List Sessions (`GET /v1/sessions`, Claude API Managed Agents beta), `agent_version` only applies when `agent_id` is also set. The `agent_id` string narrows results to sessions created with that agent, and `agent_version`, an int32 number, then narrows them to one version of it. Send both:

```bash
curl "https://api.anthropic.com/v1/sessions?agent_id=agent_011CZkYpogX7uDKUyvBTophP&agent_version=1" \
    -H 'anthropic-version: 2026-10-21' \
    -H 'anthropic-beta: managed-agents-2026-04-01' \
    -H "Authorization: Bearer $ANTHROPIC_API_KEY"
```

To filter by agent without restricting the version, pass `agent_id` alone.